To review the conversation a user had with Cowork or Claude Code on their own machine, a Claude Enterprise organization needs the session ID and a Compliance Access Key scoped to `read:compliance_user_data`. An Admin API key is refused with 403 Forbidden. Put the key in the `x-api-key` header (`x-api-key: $ANTHROPIC_COMPLIANCE_ACCESS_KEY`) and add `anthropic-version: 2026-10-21`. Expect sensitive material in the reply, because nothing hides the credentials, URLs, or personal data it contains. The Claude Compliance API request is `GET https://api.anthropic.com/v1/compliance/apps/sessions/local/{session_id}/messages`.